`get_weather` is an example tool function (a plain Python function that Claude can call) from the Claude with Amazon Bedrock course. It raises a `ValueError` if `location` is empty, and otherwise returns a weather API response as JSON. In outline:

```python
def get_weather(location):
    if not location:
        raise ValueError("location cannot be empty")
    # call a weather API and return its response as JSON
```

It illustrates two practices for any tool function: give arguments clear, descriptive names, and validate inputs, raising an error when validation fails.